**Reading an organization's rate limits from Python**

An administrator who wants to see which rate limits apply at the organization level needs GET /v1/organizations/rate_limits. The Anthropic Python SDK wraps that request in a beta method whose result is a `SyncPageCursor` holding `BetaOrganizationRateLimit` items. Listing is the single operation on this resource; an `update` method exists only on the separate workspace resource, `client.beta.organization.workspaces.rate_limits`. The organization-wide call is `client.beta.organization.rate_limits.list(**params)`.

```python
page = client.beta.organization.rate_limits.list(**params)
```